The Models API, Admin API, Compliance API, Usage and Cost API, and Message Batches API are all unavailable on Claude Models on Google Cloud (Google managed), though the Messages API is supported. Server-side fallback, requested with the `fallbacks` parameter, is unsupported there too. It has a stated replacement: use the client-side fallback pattern.